**My framework starts OAuth with a form submit. Will the Claude button's styles work on a `<button>`, or do I rewrite them?**

They work unchanged. When the route behind a Claude sign-in or Linked billing button needs a form submission such as a `POST`, swap the `<a>` for a submit button inside a form whose action is your route:

```html
<form action="/claude/billing/link" method="post">
  <button type="submit" class="claude-button">
    <!-- same inline Claude logo SVG -->
    Link your Claude organization
  </button>
</form>
```

The logo and words inside stay as they are in the link version. One extra step applies if your Content Security Policy has a `form-action` directive: add `https://auth.claude.com`, since your route redirects there. Claude Platform OAuth is a prerelease Beta Service, so behavior can change and it might not be suitable for production.